# Questions and answers on the applied Claude Managed Agents cookbooks

These answers concern notebooks in the Claude Cookbooks that use Claude Managed Agents, Anthropic's hosted runtime in which agents run in sessions.

**Which notebook responds to a chat message?**
`slack_data_bot.ipynb` does. It wraps the analyst agent from `data_analyst_agent.ipynb` in a Slack bot. Mentioning the bot with a CSV returns the report in-thread, and replies continue that same session.

**Which one begins with a pager alert?**
In `sre_incident_responder.ipynb`, an alert starts the session. The agent investigates, opens a pull request and waits for a human to approve before it merges. Working through the notebook means wiring the alert webhook, attaching a Skill and custom tools, and reviewing the whole run in the Console.

**Does any notebook run on a schedule?**
`CMA_dreaming_with_a_dynamic_workflow.ipynb` runs every night from cron. The small working "dream" that it builds exports an agent's finished sessions as transcripts, and a dynamic workflow distills them into a wiki-style memory store. Future sessions mount that store read-only.

**How does the pull request notebook limit its agents?**
`CMA_review_pull_requests.ipynb`, which finds, proves and fixes a pull request's bugs, assigns a separate agent to each step and gives it only the built-in tools required there. A budget caps each session, and both versions of the code are mounted as session resources.

**How is a bug proved in that notebook?**
The proof passes through a custom tool, and the developer's own code answers the tool with a clean test run.

**Are there other versions of it?**
`pr_review_crew.ipynb` is the Agent SDK version. The `anthropics/claude-quickstarts` repository holds the full app in its `pr-review-crew` folder.